**Am I right that a plugin's installation setting can only be applied org-wide, with no way to scope it to one group?**

No, it can be scoped. The Set Plugin Installation Setting endpoint in the organization Plugins API on the Claude platform works at two levels: the whole organization, or one RBAC Group. The request looks like this:

```
POST /v1/organizations/plugins/{plugin_id}/installation_settings/{target}
```

The same call either sets a setting or changes an existing one. It applies to organization-owned Plugins. Installation settings are what determine which members a Plugin is for, so this endpoint is how you decide that, either for everyone in the organization or for one RBAC Group.